Business continuity is the stated condition when Anthropic describes moving legacy codebases to current frameworks. In Anthropic's account, the critical business logic is kept intact as the code is modernized, and the codebase is transformed in a systematic way. Anthropic attributes this to Claude Code and lists it on its code modernization page as "systematic transformation."